A bookstore chain runs two checkers for Anthropic's access records, Anthropic's own tool and an in-house one, and its lead developer asks how much notice to plan for before the record format changes.

For the Access Transparency transparency log (beta), the safe assumption is none. The log can start writing a new leaf version, a new fixed set of fields for its entries, at any time once an `axt-verify` release that rebuilds it is published. That release should be installed as soon as it appears:

```bash
go install github.com/anthropics/axt-verify/cmd/axt-verify@latest
```

Upgrading early is safe, because a newer release also rebuilds the earlier leaf versions and verifies the log as before. The in-house verifier needs two updates before the log starts writing the new version: that version's fields, and the rule for which leaf entries to rebuild for a served event.